Curated, maintained material from an official wiki or knowledge base carries the most authority when search results are weighed. Just below it sit email announcements and the final versions of shared documents, both rated high. Meeting notes land at moderate-high, held back by the chance that they are incomplete. These rankings form the upper part of the authority scale that Anthropic's enterprise-search plugin gives Claude in its knowledge-synthesis skill.